# Code review: a clock per helper

**Context:** a Python agent team adapted from the Claude Cookbook recipe on multi-agent latency pressure and budgets, where a lead agent spawns helpers and each agent sees an elapsed-time line before every Messages API call. The recipe's clock:

```python
def clock_line(elapsed: float, budget: float | None = None) -> str:
    line = f"elapsed {round(elapsed)}s"
    if budget is not None:
        line += f" / {round(budget)}s"
    return f"[{line}]"

class TeamClock:
    def __init__(self, budget: float | None = None):
        self.start = time.monotonic()
        self.budget = budget

    @property
    def elapsed(self) -> float:
        return time.monotonic() - self.start

    def note(self) -> str:
        return clock_line(self.elapsed, self.budget)
```

The submitted change runs `clock = TeamClock(600)` inside each helper's startup code.

**Comment 1: share one clock.** The constructor records `time.monotonic()`, so each new object restarts at zero. A helper spawned 182 seconds in would read `[elapsed 0s / 600s]` and appear to have a fresh 600 seconds. Create one `TeamClock` per task and hand every agent a reference to it; that helper then reads `[elapsed 182s / 600s]`.

**Comment 2: the budget is not a timeout.** The pull request description says runs stop at 600 seconds. `budget` is only rendered on the line and is never enforced. It also arrives with no prompt text, so the second number is all an agent knows about it.

**Comment 3: keep rendering in `clock_line`.** The change formats elapsed time in minutes elsewhere. Whole seconds keep both numbers in one unit, making time remaining a single subtraction. The brackets merely separate the line from the preceding text.

**Comment 4: do not strip old lines.** The recipe's stamping function appends the line only to the newest user message, `messages[-1]`, and leaves earlier lines in the history so an agent can see how long each of its own steps took.